Once a brand review is finished, the user is offered four next steps. Claude can be asked to apply the suggestions to the full content, to fix only the high-severity issues, to check more content against the same guidelines, or to help document the brand voice for future reviews. Claude is instructed to present these choices by brand-review, a skill in the marketing plugin from Anthropic's knowledge-work-plugins GitHub repository.